At a consultancy, interns and partners share one deployment of the Claude Office add-in. Wen, the developer looking after it, has been asked to give the two groups different model lists, different locked features and different cost tags on gateway requests.

The manifest can't do that. Setting `available_models`, `disabled_features` or `inference_headers` there applies one value org-wide. Per-user values belong in the bootstrap endpoint, an HTTPS endpoint the organization hosts and names in `bootstrap_url`. At startup the add-in fetches per-user JSON from it, and the response overrides manifest values for that user.

Wen starts with `/claude-for-msft-365-install:bootstrap`. Two details matter for locked features: in bootstrap, `disabled_features` is a JSON array rather than a comma-separated list, and Anthropic's Entra app doesn't carry `disabled_features` as an extension attribute, so that route is not available.